**Q: I've wired up plenty of integrations and like to see tool names first. Which ask, get and list tools does Subtotal: For Brands expose?**

The Claude plugin Subtotal: For Brands includes `ask`, ten tools beginning with `get_`, and four beginning with `list_`.

The get tools are `get_account`, `get_connection`, `get_connection_activity`, `get_data_model`, `get_flow`, `get_metric`, `get_product`, `get_purchase`, `get_retailers` and `get_usage`.

The list tools are `list_connection_purchases`, `list_connections`, `list_flow_actions` and `list_flow_activity`.

These appear in the plugin's Claude marketplace listing next to a further group of tools for creating, deleting, disconnecting and inviting. The plugin works on verified purchase history that consumers choose to share with a brand through Subtotal.